**Q: If I review "Always allowed" on a scheduled task's page, have I seen every approval that the task can use?**

No. In Claude Desktop on third-party (3P), a scheduled task's page lists its lasting approvals under **Always allowed**, and you can remove them there, but two approvals aren't on that list.

- An **Allow for all tasks** approval for a plugin's own server can also answer a prompt in a scheduled run. The plugin's page lists it, not the task's page.
- In version 19.56994.0 or later, a scheduled task also needs an approval to exchange files with a managed MCP server. The task's page doesn't list that approval.